A data science manager has one image analysis model in production, and his team is partway through classifying its datasets. A colleague calls the company advanced, and he wants to check.

The Life Sciences AI Adoption Index, a self-assessment in Anthropic's Enterprise AI Transformation Guide for Life Sciences, puts both facts at the middle level.

AI and ML maturity runs from no AI experience beyond exploratory tools (1–2 points), to initial models in production such as predictive analytics or image analysis (3–4), to multiple AI applications deployed across the development lifecycle (5–6).

Validated data and IP governance runs from no formal data governance for AI inputs (1–2), to data classification in progress with basic access controls (3–4), to validated data sources with clear IP ownership and audit-ready provenance (5–6).

Provided that basic access controls exist, both scores are Growing capability, 3–4.